Every morning, a PR agency's digest tool has Claude read news web pages, client briefing files and broadcast transcripts, then produce a coverage summary. Clients only pick a brand name from a list, so the developer sees no way for outside instructions to get in. Then a colleague spots a blog post with a buried line addressed to AI readers.

Typing isn't the only channel. Files, transcripts, and web pages can all carry hidden instructions to Claude, and this tool reads all three. An offering that is meant to be non-promptable, with product-enforced limits on what end customers can send or see, needs protection against them. Anthropic's direction is to follow its guidance on indirect prompt injection, the term for this kind of planted instruction, and to connect only the tools and data that the summary task needs.